# Lab exercise: capture a server's tools, then freeze them (Python SDK)

**Goal.** Observe tool list pinning, a beta capability of the MCP connector in the Claude Messages API. Remote Model Context Protocol (MCP) servers may alter their tools at any moment; a pinned list keeps what Claude receives constant through a conversation. Pinning needs `mcp-client-2026-09-15` or `mcp-client-2026-11-21`, whichever single one your platform accepts.

**Setup.** Substitute your own server URL and token.

```python
import anthropic

client = anthropic.Anthropic()

def ask(toolset):
    return client.beta.messages.create(
        model="claude-opus-5-6",
        max_tokens=1024,
        betas=["mcp-client-2026-09-15"],
        mcp_servers=[{
            "type": "url",
            "url": "https://example-server.modelcontextprotocol.io/sse",
            "name": "example-mcp",
            "authorization_token": "YOUR_TOKEN",
        }],
        tools=[toolset],
        messages=[{"role": "user", "content": "What tools do you have available?"}],
    )

toolset = {"type": "mcp_toolset", "mcp_server_name": "example-mcp"}

first = ask(toolset)
listing = next(block for block in first.content if block.type == "mcp_tool_listing")

pinned = [
    {"name": tool.name, "description": tool.description, "input_schema": tool.input_schema}
    for tool in listing.tools
]
second = ask({**toolset, "tools": pinned})
print([block.type for block in second.content])
```

**Observe.**

1. The first toolset has no `tools` field, so the API asks the server and returns an `mcp_tool_listing` block, its record of the server's tools.
2. `pinned` becomes the `tools` field of the second `mcp_toolset`. Print it and confirm that each `name` is the server's own tool name, without `example-mcp` added.
3. The final printout contains no `mcp_tool_listing`, because the API made no request to the server for its tools.

**Extension.** The `betas` list is the SDK's way to fill the `anthropic-beta` HTTP header, where several names are comma-separated. Names for other beta features can sit beside the MCP one in that list, but keep only one `mcp-client` name.